A gym chain just added a newly purchased studio brand to its head-office report of Claude add-ons. The studio's ID was copied correctly, yet that one row comes back as not found.

In the Plugins API, available to Claude Enterprise organizations, a read that names an organization in `organization_id` returns `404` in three cases worth checking in turn:

1. The named organization is not under the key's parent organization.
2. The API is not available to that organization. Claude Console organizations and those with HIPAA readiness enabled cannot use it.
3. The key cannot read linked organizations and names one other than its own, as happens with a `read:plugins` key.

Because the chain's other brands load with the same key, the first two causes are the likely ones. A malformed ID would have returned `400`.